Non-exploitable findings fell significantly once security teams let their scanning agents compile code, run tests and detonate a proof of concept (a working demonstration of the exploit) inside a sandbox. The reason lies in the limits of static scanning, where the model only reads code: with no way to check path reachability or compensating controls, it might report code-correctness bugs that cannot be exploited. Anthropic gives this as a further purpose of the sandbox, beside isolation, in its Claude Opus guide "Using LLMs to secure source code" of May 27, 2026.